**Setting group spend limits in Claude Enterprise**

Group spend limits are available to organizations on the Claude Enterprise plan. Each one is a per-user monthly amount attached to a group, and it covers every member of that group, which saves setting limits person by person. Owners, Primary Owners, and custom roles with the Billing permission set to "Can manage" work with them in Organization settings > Usage.

**Give a group a limit**

1. In Organization settings > Usage, open the "By group/tier" tab.
2. Locate the group, click the menu button on its right, and choose "Edit limit."
3. Pick "No member limit," or pick "Member limit" and type an amount.
4. Click "Save."

Anyone in the group who already has an individual spend limit stays under that individual limit, because it overrides the group's.

**Decide what happens when groups overlap**

A person can belong to several groups that each have a limit. The Multi-group spend limit setting settles which one counts. Find "Member limit from groups" in the Spending defaults section and use the dropdown to choose "Higher group limit" or "Lower group limit."

**Watch the effect**

At the top of Organization settings > Usage, the "Blocked by a spend limit" section shows how limits are affecting the organization. It was designed for usage-based Enterprise plans. An organization that has no usage-based seats sees less: only the number of members who are currently blocked or close to their limit.